**Anthropic retries failed writes for three days, right? So a 60-hour outage on our EFS bucket should be survivable.**

Don't plan around three days. In Enterprise Frontier Safeguards (EFS, in beta), customer-owned storage keeps a workspace's Sealed Safety Data in a bucket in your own cloud account, and Anthropic does retry a write to that bucket when it fails. The window you can count on, though, is about 46 hours, measured from the request whose data couldn't be written. Past that point you can lose the data, so a 60-hour outage puts the earliest requests at risk. The window comes with a second condition: every workspace has to stay on that bucket while you repair it. Restore the bucket as soon as you can, since the clock starts separately for each request.